Corporate proxies that authenticate with NTLM, Kerberos, or a similar advanced method call for a different approach in Claude Code than basic authentication does. For basic authentication, a username and password in the proxy URL are enough. For the advanced methods, the suggested route is to consider a service that supports the method in question, namely an LLM gateway.